**Will every model change in my traffic show up as a MISMATCH and inflate the prefix-break count in the preserved-thinking migration tools?**

No, both tools keep switches separate. `prefix_diff.py`, which compares pairs of Claude API requests, labels the pair where the `model` field changed as `model_switch=A->B` and never marks the model change itself as a MISMATCH. The probe counts thinking blocks the current model couldn't read (`model_binding_mismatch` entries) as `model_drops=N` for each turn and `model_drop_turns` for each conversation, apart from its prefix-break count.

Use those two figures to report reasoning lost by routing. If a switch also triggers an edit, such as stripped thinking blocks or a re-rendered system prompt, that edit is an ordinary prefix break.